One action on a Claude Managed Agents vault can produce several webhook events. Deleting a vault that holds three credentials emits `vault.deleted` plus three `vault_credential.deleted` events, and archiving it emits `vault.archived` plus a `vault_credential.archived` per credential. Creation is reported by `vault.created` and `vault_credential.created`. The remaining vault event in this beta feature, `vault_credential.refresh_failed`, covers an `mcp_oauth` credential that cannot be refreshed.